`list_extension_inbound_block_rules_stat` and `extension_inbound_block_rule_stat` are Zoom Phone scope resources whose names mention extensions, yet they belong to endpoints about an account's inbound blocked statistics. In the granular OAuth scopes reference of the partner-built Zoom plugin (anthropics/knowledge-work-plugins), the first is paired with listing those statistics and the second with deleting them. Both come as `:admin` or `:master`, for example:

```
phone:read:list_extension_inbound_block_rules_stat:admin
phone:delete:extension_inbound_block_rule_stat:admin
```